**Migrating from a Zoom JWT app**

The JWT app type on Zoom Marketplace is deprecated, and the authentication-flows guide in the partner-built Zoom plugin for Claude gives five steps for moving off it:

1. Create a Server-to-Server OAuth app.
2. Request the same scopes.
3. Replace JWT token generation with the OAuth token endpoint.
4. Test all endpoints.
5. Delete the JWT app.

Deletion comes last, after testing.